Live answers about Indian Railways can be brought directly into a Claude conversation: whether a train is running, what a station board shows, which services link two stations, what seats and fares exist, where a coach is positioned, and the status of a PNR (a booking's reference number). Saved trips and alerts come with these answers, which rest on live and timetable data. The connector that supplies them is RailCore, found in the Claude marketplace on claude.com.